To use one version number across Opus, Sonnet and Haiku, a team has to look for a number that all three current Claude families share. Version 5.6 does not work, because it exists only as `claude-sonnet-5-6` and `claude-opus-5-6`. Version 5.5 does, through `claude-haiku-5-5`, `claude-sonnet-5-5` and `claude-opus-5-5`. Limits are the same either way: these five Active models all have 1M context and 128K max output.